**Briefing: Who Does What in the Content Policy Enforcement Pipeline**

**Subject.** This briefing covers the division of labor in "Content policy enforcement with Claude," a cookbook in Anthropic's claude-cookbooks repository.

**Key point.** Claude appears at exactly two points, the compiler and the extractor, and the verdict comes from neither. The compiler belongs to authoring, where policy prose becomes a validated, versioned ruleset. The extractor belongs to runtime, where each submission is turned into typed fields for a pure-function rule engine.

**How rules are authored.** Each policy clause is turned into rules written over a field schema that the developer defines. Claude's output is checked before use: a static validator tests every rule against the schema and returns problems to Claude for correction.

**What happens to difficult clauses.** Two kinds receive special handling. A clause that needs judgment, for which the cookbook's example is "no one who looks under 25," becomes a judged field and is answered during extraction. A clause that can't be checked at all is placed on a list of uncompilable clauses, so it is not quietly dropped.

**How verdicts are produced.** The engine is roughly 200 lines of plain Python and calls no model. It applies the rules to the extracted fields and returns a verdict with a trace of which rules fired and why. Identical inputs yield the identical verdict every time.

**Where to look.** The engine and the two Claude stages live in `engine.py` and `pipeline.py`. The notebook `guide.ipynb` imports them and covers topics that include the rule language, LLM assertions, adding rules from plain English and a domain swap. For testing, `evaluation/run_eval.py` runs the full pipeline on labeled samples from all three of the cookbook's domains.